An organization that wants a member to have access to billing or privacy, but does not want to make that person an Owner, has a way to do so on a Claude Enterprise plan. Access to individual administrative areas can be granted separately from ownership. The feature that provides this is the custom role, which on Enterprise plans includes admin permissions for specific areas.